**My script grants one plugin to a dozen groups in parallel, and a few calls come back 503. Should I worry?**

Those calls are recoverable, but the script should run them in sequence. Installation settings control who can use an organization-owned plugin, and the Claude Enterprise Plugins API expects writes to them for the same plugin one at a time. You set one with:

```
POST /v1/organizations/plugins/{plugin_id}/installation_settings/{target}
```

When several writes for one plugin arrive at the same time, some can be answered with `503` and the header `x-should-retry: true`. Those are safe to send again after a second or two. This behavior is separate from the rate limits, so staying under 60 writes per minute doesn't prevent it.